**`/doctor prompt-audit`**

`/doctor prompt-audit` is a Claude Code command whose checks were widened in version 2.1.354 (December 21, 2026). It began checking saved memories. It also began finding writing-style rules that make Claude's writing worse, with "sacrifice grammar" given as an example of such a rule. Run it inside a Claude Code session:

```
/doctor prompt-audit
```